The diligence-issue-extraction skill in Anthropic's corporate-legal plugin (claude-for-legal repository) checks `## Matter workspaces` in the practice-level CLAUDE.md. For in-house users `Enabled` defaults to `✗`, and practice-level context is used. If workspaces are enabled with no active matter, Claude is told to ask the user to say `practice-level` or run:

```
/corporate-legal:matter-workspace switch <slug>
```

Claude then loads the active matter's `matter.md`, writes outputs to `matters/<matter-slug>/`, and is instructed never to read another matter's files unless `Cross-matter context` is `on`.